Photographers testing a portfolio builder say its pages could belong to anyone, with Inter headlines and a predictable grid. Users call this the "AI slop" aesthetic. A short directive in the system prompt steers Claude Sonnet 5 away from it:

```text
<frontend_aesthetics>
NEVER use generic AI-generated aesthetics like overused font families (Inter, Roboto, Arial, system fonts), cliched color schemes (particularly purple gradients on white or dark backgrounds), predictable layouts and component patterns, and cookie-cutter design that lacks context-specific character. Use unique fonts, cohesive colors and themes, and animations for effects and micro-interactions.
</frontend_aesthetics>
```

The snippet pairs well with two other techniques for design variety: writing a concrete spec, or asking the model to propose directions before building. For fuller treatment, the `anthropics/claude-code` repository on GitHub contains the frontend-design skill.